Take a 1,500-token preamble marked with `cache_control` in a Claude API request. It is too short to be cached on Haiku 3.5, Mythos Preview or Opus 4.7, where the floor is 2048 tokens, and the miss is silent. The same preamble is long enough for Sonnet 4, Sonnet 4.5, Sonnet 4.6, Claude Sonnet 5, Opus 4, Opus 4.1 and Claude Opus 4.8, whose floor is 1024 tokens. That per-model floor is called the minimum cacheable prefix.